# Design note: one streaming layer for synchronous and asynchronous callers (Anthropic Java SDK)

This service calls Claude through the Anthropic Java SDK, prints text deltas (the increments of text in a streamed response), and returns the assembled message. Below, `createParams` is a `MessageCreateParams`, `streamResponse` is the `StreamResponse` from `client.messages().createStreaming(createParams)`, and each request gets `messageAccumulator = MessageAccumulator.create()`. `IO.print()` assumes JDK 25.

**Synchronous path.** The accumulator attaches through `Stream.peek()`:

```java
streamResponse.stream()
    .peek(messageAccumulator::accumulate)
    .flatMap(event -> event.contentBlockDelta().stream())
    .flatMap(deltaEvent -> deltaEvent.delta().text().stream())
    .forEach(textDelta -> IO.print(textDelta.text()));
```

**Asynchronous path.** The accumulator moves into the `subscribe()` lambda, and `join()` waits for completion:

```java
client.async().messages()
    .createStreaming(createParams)
    .subscribe(event -> messageAccumulator.accumulate(event).contentBlockDelta().stream()
        .flatMap(deltaEvent -> deltaEvent.delta().text().stream())
        .forEach(textDelta -> IO.print(textDelta.text())))
    .onCompleteFuture()
    .join();
```

Both paths finish with `messageAccumulator.message()`.

**Beta types.** Where a path needs a `BetaMessage`, it swaps in `BetaMessageAccumulator`; the usage pattern stays the same.

**Threads.** We choose the executor for async stream handlers once, when building the client:

```java
AnthropicClient client = AnthropicOkHttpClient.builder()
    .fromEnv()
    .streamHandlerExecutor(Executors.newFixedThreadPool(4))
    .build();
```

A caller that wants another executor for an individual stream supplies it as the second argument, as in `subscribe(chunk -> IO.println(chunk), executor)`, where `executor` is any `java.util.concurrent.Executor`.